To keep his Claude Code skills lightweight and easy to maintain, Skyline's principal developer Brendan MacLean avoids copying documentation into them. Every skill (an open-format package of capabilities and expertise for agents) instead directs Claude to a central documentation knowledgebase where the content lives. For the Skyline protein analysis project at the MacCoss Lab, this approach goes by the name "reference do not embed."